An upload summary at a documentary film collective prints lines like "None (0 characters)" and occasionally crashes on `len(None)`. It is Python code inside the collective's AI security server, which Inference hooks call for allow or deny verdicts. The feature is available only to Claude Enterprise organizations.

Uploads appear as `attachment` blocks. In them, `file_name` is the original file name or path, `size_bytes` is the size of the original file, and `text` carries text content when available, such as extracted document text, an audio transcript, or link metadata. Any of these can be `null` when the value isn't known. An image, such as a location still, arrives with both `file_name` and `text` set to `null`.

```python
name = block.get("file_name") or "(unnamed)"
text = block.get("text") or ""
size = block.get("size_bytes")  # can be None; measures the file, not the text
print(name, size, len(text))
```